**Violation monitoring in Anthropic Sandbox Runtime: macOS compared with Linux**

Anthropic Sandbox Runtime (srt) sandboxes processes with `sandbox-exec` on macOS and `bubblewrap` on Linux. Its README lists three responses to a sandboxed process that tries to access a restricted resource. The operation is blocked at the OS level with an `EPERM` error, the violation is logged by a platform-specific mechanism, and the user is notified. In Claude Code, that notification triggers a permission prompt. The platforms differ in how a person finds out what was blocked.

| | macOS | Linux |
|---|---|---|
| Built-in reporting | System sandbox violation log store, which srt taps into | None provided by bubblewrap |
| Detail available | Real-time notifications of what was attempted and why it was blocked | System call traces, filtered for `EPERM` |
| Command-line tool | `log stream` | `strace` |

On macOS the log store is the same mechanism that Claude Code uses to detect violations. This command shows them live:

```bash
log stream --predicate 'process == "sandbox-exec"' --style syslog
```

For Linux the README recommends tracing system calls. The first command below catches all denied operations, the second narrows to file operations, and the third to network operations:

```bash
strace -f srt <your-command> 2>&1 | grep EPERM
strace -f -e trace=open,openat,stat,access srt <your-command> 2>&1 | grep EPERM
strace -f -e trace=network srt <your-command> 2>&1 | grep EPERM
```